# Why a removed user reappears or lingers in Claude Enterprise

A person who was removed in Claude alone returns to the Claude Enterprise organization at their next single sign-on (SSO) login. A person taken out of the identity provider (IdP) app may remain listed as a member until an admin acts, which is how JIT (just-in-time) provisioning behaves. The arrangement in which removal from the IdP app carries through to Claude with no further step is SCIM.